A screenshot of what one repetition produced and a document supplied as input to the prompt go in separate places in a hillclimb `state.json` (claude-api skill, schema v2). The output screenshot is recorded as just a relative path string on the repetition, in `RepResult.attachment`. Input artifacts are a list of `Attachment` objects on the eval row, shown in the transcript view above the first user turn, and that list is `Example.attachments`.

```json
{
  "id": "ui-1",
  "prompt": "Rebuild this layout.",
  "attachments": [{ "ref": "inputs/mock.png" }],
  "results": {
    "v1": [{ "scores": { "match": 7 }, "attachment": "out/ui-1.png" }]
  }
}
```